Six design jobs each have a specialized skill in one Claude plugin: editing an existing design, resizing a design for social platforms, creating designs in bulk from spreadsheet data, checking compliance with a brand kit, getting structured design feedback, and having comment feedback implemented automatically. Of these six, bulk creation carries its own condition, a Canva Enterprise plan. The plugin that bundles these skills is Canva, listed in the Claude plugin marketplace.